A support tool built on Claude Managed Agents needs to tell a user whether their session is waiting for input or has paused at its budget. The webhook that announced the idle state is thin, with just an event type and resource IDs. Fetching the session with `client.beta.sessions.retrieve()` in the Python SDK does not settle it either, because the session object lacks a field for the cause. The answer sits in the session's event list: the most recent `session.status_idle` event carries `stop_reason`, which is the value the tool should check.